Changing data in a RainFocus-powered event from Claude depends on a RainFocus admin, who turns on write actions one tool at a time. The listed changes include managing registration codes, creating or updating accounts, setting up and managing meetings with added participants, and updating booth and exhibitor records such as staff assignments. These capabilities, along with availability checks for meeting programs, belong to the RainFocus connector in the Claude marketplace.